At the start of setup, a controller named his plant's ERP and maintenance software, and neither was among the systems the plugin tests. He wants a summary of what could be done about each.

Step 12, Connector options, of the `onboarding` skill in the Claude for Manufacturing plugin produces that summary. It runs once, after the gaps list of missing items. It covers every system named in Step 1 that is not one of the four supported connectors: Microsoft 365, Oracle NetSuite, Infor M3 and Autodesk Fusion.

The result is a single table with four columns: *System · What exists · Route · Next step*. Claude follows the procedure in `reference/connector-options.md` to fill it. The table only reports options. The controller's systems run on exports in the meantime, and onboarding attempts no connection to them.